# Self-check: true or false on background compaction

Background compaction is a beta feature of the Messages API in which a summary request runs while the conversation continues on its full history. Judge each statement before reading its answer.

**1. "Everything listed on Amazon Bedrock is also listed on Amazon Bedrock (bedrock-runtime)."**

False. Claude Mythos 5 is listed for background compaction on Amazon Bedrock and not on bedrock-runtime.

**2. "Six models are on bedrock-runtime's list but missing from Amazon Bedrock's."**

True. They are Claude Fable 5.2, Mythos 5.2, Opus 5.6, Opus 4.6, Sonnet 5.6 and Sonnet 4.6.

**3. "Amazon Bedrock lists four Opus models."**

True: Claude Opus 5.5, 5, 4.8 and 4.7. Two Fable models (5.1 and 5), two Mythos models (5.1 and 5), two Sonnet models (5.5 and 5) and Claude Haiku 5.5 bring its total to 11.

**4. "Some cloud platform lists more models than the Claude API."**

False. The Claude API's 18 models are the largest set: Claude Fable 5.2, 5.1 and 5; Claude Mythos 5.2, 5.1 and 5 plus Claude Mythos Preview; Claude Opus 5.6, 5.5, 5, 4.8, 4.7 and 4.6; Claude Sonnet 5.6, 5.5, 5 and 4.6; and Claude Haiku 5.5. All of them have beta status for this feature.

**5. "Turns added while the summary is being written are replaced by the summary."**

False. Only the messages that the compaction request held are replaced. Turns that arrive during the wait are kept turns and remain after the block.

**6. "Thinking in those turns is always valid after the swap."**

False. For an application that sends thinking blocks back on a model with preserved thinking, the thinking in kept turns stays valid only while the conditions for kept thinking hold.